**Q: My nf-core/atacseq run finished but there's no `deseq2/` folder. Am I right that it depends on handing the pipeline a separate design file?**

You are. According to the bio-research plugin's reference for nf-core/atacseq 2.1.2, the `deseq2/` folder appears in the results if the `--deseq2_design` option is provided. That option serves differential accessibility analysis, and it takes a design file: a CSV with the two columns `sample,condition`, assigning each sample name to a condition.

```csv
sample,condition
CONTROL,control
TREATMENT,treatment
```

In the reference's example, `CONTROL` and `TREATMENT` are the same names that appear in the samplesheet's `sample` column. Save the file as `design.csv` and add this to the run command:

```bash
--deseq2_design design.csv
```